For a business-school teaching tool, a Python developer has already created an agent and an environment. Now she wants a script that produces a sample valuation workbook and keeps improving it against her criteria.

An outcome in Claude Managed Agents (beta) does this with two SDK calls. The first opens a session on the existing `agent` and `environment`, which are both created separately. The second sends a `user.define_outcome` event carrying the goal and the rubric, where `RUBRIC` is her markdown criteria and `client` is an `Anthropic()` instance:

```python
session = client.beta.sessions.create(
    agent=agent.id,
    environment_id=environment.id,
    title="Financial analysis on Costco",
)

client.beta.sessions.events.send(
    session_id=session.id,
    events=[
        {
            "type": "user.define_outcome",
            "description": "Build a DCF model for Costco in .xlsx",
            "rubric": {"type": "text", "content": RUBRIC},
            "max_iterations": 5,
        }
    ],
)
```

Here `max_iterations` raises the iteration limit from its default of 3.